When prompts and harnesses designed for earlier models are reused with Claude Fable 5.2 or Claude Mythos 5.2, several areas deserve review because these two models differ there. The areas include how long tasks get finished, approvals, code ownership, delegation to subagents and caution that builds up. Effort calibration, progress updates shown to users, final reports and safeguard refusals differ as well. Anthropic treats all of these topics, for both models, in the guide "Prompting Claude Fable 5.2".